Renaming is off the table: other teams at an elevator-maintenance firm already call the Microsoft Foundry deployment `team-a-opus`. The fault-log agents on the firm's self-hosted Claude Managed Agents server name `claude-opus-5-6`, and their developer would rather not edit them.

A request to Foundry names a deployment, and the server fills in the model ID as that name. When the two differ, `inference.model_id_overrides` maps one to the other:

```yaml
inference:
  provider: foundry
  foundry:
    resource: my-resource
  model_id_overrides:
    claude-opus-5-6: team-a-opus
```

The left side is the Claude API ID and the right side is the account's name for it. Both must refer to the same model, since the server builds each request for the model that the agent names. The setting also works for Amazon Bedrock (`claude-opus-5-6: us.anthropic.claude-opus-5-6`) and Google Cloud (`claude-haiku-4-5: claude-haiku-4-5@20251001`).